Six figures in an S&P Global earnings preview are drawn by ready-made functions, since custom inline Chart.js code is forbidden. Figure 1 uses `createRevEpsChart`, Figure 2 `createMarginChart`, Figure 3 `createRevGrowthChart`, Figure 5 `createAnnotatedPriceChart`, Figure 6 `createCompPerfChart` and Figure 7 `createPEChart`. A call for Figure 2 takes this shape:

```js
createMarginChart('chart-margins', [...], [...], [...]);
```

The `earnings-preview-single` skill describes these helpers as pre-built and debugged. They come from `report-template.md`, which also holds the report's HTML template and CSS.